**Trusting a corporate root certificate for Amazon Bedrock calls**

Behind a TLS-inspecting proxy, Claude Code has to trust your corporate root certificate when it talks to AWS. No Amazon Bedrock-specific step is needed if that certificate is already in the operating system trust store or the `NODE_EXTRA_CA_CERTS` bundle. This holds for token counting, model discovery, the setup wizard's model checks and credential verification, and the STS and SSO calls that resolve role credentials, among other AWS requests. All of them follow Claude Code's CA certificate store configuration, with gaps in releases earlier than v2.1.261.